For a community astronomy club's website, a volunteer wants a helper that takes a request such as "write a script for this calculation," runs the code somewhere isolated and reports back. He has no idea what has to exist before the first request can be sent.

Claude Managed Agents, in beta, handles this, and a first run with the Python SDK on the Claude API follows four steps in order:

1. Define an agent, meaning the model, system prompt and tools, with `client.beta.agents.create`.
2. Define an environment, the sandbox where the agent runs, with `client.beta.environments.create`.
3. Call `client.beta.sessions.create` to start a session, a running instance that references both the agent and the environment.
4. Open the session's event stream, send a user event carrying the request, and handle events as they come in.

Here `client` is `Anthropic()` from the `anthropic` package. The session step comes third because it needs the IDs that the first two steps return.